**I remember Claude Desktop always using its own SSH client on Windows. Why is `ssh.exe` suddenly involved when someone adds a new host?**

The default changed with version 4.16336.0. From that version of Claude Desktop on, a Windows device uses its OpenSSH client by default for any new host in an SSH remote session. Hosts that the device already connects to aren't switched, and they keep using the built-in client. What you remember is accurate for earlier versions, which default to the built-in client for every host. A single updated PC can therefore reach older hosts through the built-in client and newly added hosts through OpenSSH. The `sshTransport` key overrides the default when you want the same client for all hosts.